# How to bring a second directory's skills and instructions into Claude Code

The `--add-dir` flag gives a Claude Code session additional directories. Two releases in early 2026 set what Claude Code loaded from those directories, and they treated skills and `CLAUDE.md` files differently.

**Step 1: check your version.** Run `claude --version`. Loading `CLAUDE.md` from additional directories arrived in 2.1.20 (January 27, 2026), and loading skills from them arrived in 2.1.32 (February 5, 2026).

**Step 2: place the skills.** Put them in `.claude/skills/` inside the additional directory. Version 2.1.32 began loading skills from that location automatically once the directory was passed with `--add-dir`.

**Step 3: opt in to `CLAUDE.md` loading.** When 2.1.20 added support for `CLAUDE.md` files in additional directories, the flag alone was not enough. The feature also required the environment variable `CLAUDE_CODE_ADDITIONAL_DIRECTORIES_CLAUDE_MD=1`.

```bash
export CLAUDE_CODE_ADDITIONAL_DIRECTORIES_CLAUDE_MD=1
claude --add-dir ../shared-tooling
```

In this example, the skills under `../shared-tooling/.claude/skills/` load because of the flag, and the `CLAUDE.md` in `../shared-tooling` loads because both the flag and the variable are present.

**Step 4: consider the room available for skill descriptions.** Skill descriptions fit within a character budget, and descriptions beyond it can be truncated. Release 2.1.32 tied that budget to the context window, at 2% of context. As a result, people working with larger context windows could see more skill descriptions without truncation.